The Zoom Meeting SDK for Linux is downloaded from marketplace.zoom.us as `zoom-meeting-sdk-linux_x86_64-{version}.tar`. The `meeting-sdk/linux` skill in the partner-built Zoom plugin (anthropics/knowledge-work-plugins) says to extract it with `tar xzf`, place the `h/*` headers in `demo/include/h/`, put `lib*.so` and `qt_libs` in `demo/lib/zoom_meeting_sdk/`, copy `translation.json` into that directory's `json/` folder, and finish with a required symlink.

```bash
tar xzf zoom-meeting-sdk-linux_x86_64-{version}.tar

mkdir -p demo/include/h demo/lib/zoom_meeting_sdk
cp -r h/* demo/include/h/
cp lib*.so demo/lib/zoom_meeting_sdk/
cp -r qt_libs demo/lib/zoom_meeting_sdk/
cp translation.json demo/lib/zoom_meeting_sdk/json/

cd demo/lib/zoom_meeting_sdk && ln -s libmeetingsdk.so libmeetingsdk.so.1
```